**The default `ant` format is supposed to be indented JSON, yet retrieving an agent by hand printed none. What am I missing?**

You ran into the terminal behavior of the Anthropic CLI. When you run an `ant` list or retrieve command at a terminal and give no `--format`, it opens `explore`, an interactive text interface (TUI), in place of printed output. In releases before `ant` 2.17.0, `stream` commands opened `explore` under the same conditions.

The trigger is the missing flag, so name a format when you want text on the screen:

```sh
ant beta:agents retrieve --agent-id agent_01... --format json
```

`explore` is also one of the values that `--format` accepts, so you can request it on purpose with `--format explore`.